**Cloudinary connector: download and archive tools**

The Cloudinary connector for Claude has three tools in its download and archive group: `download-asset`, `download-asset-backup` and `generate-archive`. Two of them begin with the word download, one named for an asset and one for an asset's backup, and the third is named for generating an archive. They are part of the 22 tools shown on the connector's page in the Claude marketplace.